A non-promptable offering on Claude Platform can serve all of its end customers (your own customers who use the offering) with Enterprise Frontier Safeguards (EFS). Eligibility is required of just one group: end customers who store their own safety data and review their own Safety Cases. The offering's remaining end customers can be served with EFS without having to be eligible.